**Questions and answers: the Zoho Sprints MCP connector**

*Where is the connector listed?*
It appears in the Claude marketplace on claude.com, under the name Zoho Sprints, at `https://claude.com/marketplace/plugins/zohosprints`.

*What is it for?*
Its listing says that the Zoho Sprints MCP Server lets AI assistants manage agile projects, sprints, work items and development workflows using natural language. MCP is the Model Context Protocol, through which a server makes tools available to an assistant. "Natural language" means ordinary wording, as a person would write or speak it.

*Which kinds of data does it cover?*
According to the listing, there are four named kinds plus a general category. The named ones are projects, sprints, work items and users, and the general category is related project data.

*How many tools does it provide, and what are they called?*
There are four tools, and every name begins with the prefix `ZohoMCP_`:

```
ZohoMCP_executeTool
ZohoMCP_getFeatures
ZohoMCP_getSchema
ZohoMCP_listTools
```

*Is there a separately named tool for each kind of data?*
None of the four tool names mentions a project, a sprint, a work item or a user. The kinds of data come from the listing's description of the connector, while the tool list consists only of `ZohoMCP_executeTool`, `ZohoMCP_getFeatures`, `ZohoMCP_getSchema` and `ZohoMCP_listTools`.